Less boilerplate between a Model Context Protocol (MCP) server and Claude is the goal of four beta functions in the Anthropic TypeScript SDK. What an MCP server provides (tools, prompts and resources) is expressed in MCP types, while requests to Claude need Claude API types, and these functions do the conversion. One covers tools, one covers prompt messages, and two cover resources. A single module exports them all:

```typescript
import { mcpTools, mcpMessages, mcpResourceToContent, mcpResourceToFile } from "@anthropic-ai/sdk/helpers/beta/mcp";
```